**Grading a team's alerts from its own incidents**

The oncall-setup skill in Anthropic's oncall-kit repository, a reference implementation that is not maintained, is a markdown instruction file that walks Claude through setting up an assisted on-call in five gated phases. In Phase 1, called Mine, Claude reads the team's resolved incidents to draft triage playbooks. The same incidents also show how well the team's alerting performed, and the skill has Claude write that up as an alert-coverage report.

The report looks for three signatures. A *coverage gap* is an incident that a human noticed with no alert firing, and it leads to a proposal for a new rule, for example one that "would have caught INC-311, INC-322". A *late alert* fired long after the observable onset of the problem, so Claude proposes a tightened threshold or window and attaches the onset evidence. *Noise* is a rule that fired repeatedly with no incident, and the proposal is retirement or a raised threshold. Each item carries provenance. All of them are drafts for humans to review at the gate, and none is installed during Phase 1.

The report goes into `alert-coverage.md` at the repo root and stays there permanently. Later post-incident proposals and decisions are appended to it, so that a proposal the team declined is not proposed again.

The form that proposals take is settled in Phase 2, the Interview. The team names the alerting tool to target and a paste-ready native form: monitor JSON, Terraform, PromQL or UI steps. Prose is not acceptable output, because a proposal is defined as something a human can install in under a minute. By default Claude drafts and a human installs, which keeps the kit fully read-only, with no write credentials to monitored systems.